Tomasz maintains a monorepo and often brings a shared design-system folder into his Claude Code session with `/add-dir`. He wrote a script that draws the status bar, and he keeps forgetting which extra folders he has brought in. His workaround is a scratch file that he updates by hand and that the script prints.

The scratch file became unnecessary with Claude Code 2.1.47 (February 18, 2026). That release added `added_dirs` to the `workspace` section of the statusline JSON, the data that Claude Code exposes to external statusline scripts. It exposes the directories added via `/add-dir`. Tomasz changes his script to read `added_dirs` inside `workspace` and print what it finds there, so the bar reflects the session's added directories on 2.1.47 or later.